**Uploading and sending a fax with Zoom Phone**

A developer adding fax support to a Zoom Phone integration meets two differently shaped paths. Uploading a fax file goes to a path that starts with `/fax` rather than `/phone`:

```
POST /fax/files
```

Sending a fax goes to a path that keeps the `/phone` prefix:

```
POST /phone/fax/documents
```

In the Fax tag of the Zoom plugin's Phone API reference (anthropics/knowledge-work-plugins), the upload is named `UploadFaxFiles` and the send is named `SendEFax`.